One exact match is the condition for a safe text replacement when Claude edits files through the Claude API. With no match there is nothing to change, and with several the edit could land in unintended places. The application should check for a single occurrence of the old text, and otherwise send Claude an error message that fits the case. This uniqueness check belongs in any handler for `str_replace`, a command of the text editor tool named `str_replace_based_edit_tool`.